**Case study (illustrative): climbing the cost ladder for a summarization eval**

A developer has 40 cases for a Claude API summarization feature, each graded pass or fail over 2 reps (repeated runs per case). Before paying for a hillclimb, she writes down three numbers:

- Noise floor, the margin of chance in a score difference: about ±11 points, from the rough pass-rate estimate `1/sqrt(40·2)`.
- Headroom, the ceiling minus the baseline: 20 points.
- Smallest improvement she would actually ship on: 5 points.

The floor fits inside the headroom but is more than double the 5 points. Exceeding either number is disqualifying, so this eval cannot resolve the change she cares about. She works through four levers, cheapest first.

**More reps.** These cost the least, and her paired comparison gets extra value from them. Five reps bring the estimate to about ±7, which is still too wide.

**More cases.** This is the second rung. Cases and reps shrink the same noise, so she revises both in one budget. She also notes that the two counts should have been planned together when the set was first sized.

**A richer metric.** Third comes replacing the binary grade with a pairwise metric, which compares two outputs, or a continuous one, which scores on a scale. Either can raise resolution.

**A trimmed set.** The last lever is to iterate only on discriminating cases, the ones that separate the variants. It carries a condition: a confirming run on the full set at the end.

Her plan is 100 cases at 5 reps, for an estimate near ±4.5, just under the 5-point target. She keeps the metric change and the trimming in reserve in case the floor computed from the new baseline run comes out wider than the estimate.